`data-consolidate`, the Claude for Manufacturing skill that produces a plant's consolidated dataset, does not need any connector in order to run. When no connector is available at all, it works from the export folder alone, meaning the folder where the plant's scheduled exports land. The skill counts that as a complete outcome. It asks one thing of Claude in this situation: to state which sources were file-sourced.